**Q: Could someone show me a really small MCP tool in Python? I learn best from a tiny example.**

Here is a tool that adds two integers, written for version 1 of the MCP Python SDK:

```python
from mcp.server.fastmcp import FastMCP
from pydantic import Field

mcp = FastMCP("DocumentMCP", log_level="ERROR")

@mcp.tool(
    name="add_ints",
    description="Add two integers together",
)
def tool_fn(
    a=Field(description="First number to add"),
    b=Field(description="Second number to add"),
) -> int:
    return a + b
```

The decorator gives the tool its name, `add_ints`, and its description. Each `Field` describes one parameter, and the function body does the work. The SDK generates the tool schema that Claude needs from these pieces. Install `"mcp[cli]<2"` to run it, because version 2 renamed `FastMCP` to `MCPServer` and the first import fails there.